**Pull request description: keep prompts by `custom_id` and resend refused Claude batch items (Python SDK)**

*Why.* Our support-ticket summarizer submits a Claude Message Batch and then throws its inputs away. Batch results carry a `custom_id`, the identifier attached to each request, but they don't repeat the request itself. Without our own record, a request refused by a safety classifier can't be rebuilt.

*What changes.* We keep a mapping from `custom_id` to prompt text and add a retry step that uses the Anthropic Python SDK. `MESSAGE_BATCH_ID` must hold the ID of a batch that has ended.

```python
client = anthropic.Anthropic()
batch_id = os.environ["MESSAGE_BATCH_ID"]
prompts = {
    "ticket-101": "Summarize: my router drops connections at night.",
    "ticket-102": "Summarize: port scans keep appearing in our logs.",
}

retries = []
for entry in client.messages.batches.results(batch_id):
    result = entry.result
    if result.type == "succeeded" and result.message.stop_reason == "refusal":
        retries.append({
            "custom_id": entry.custom_id,
            "params": {
                "model": "claude-opus-4-8",
                "max_tokens": 1024,
                "messages": [{"role": "user", "content": prompts[entry.custom_id]}],
            },
        })

if retries:
    batch = client.messages.batches.create(requests=retries)
    print(batch.id)
```

*Notes for reviewers.*

- Every entry yielded by `results(batch_id)` has a `custom_id` and a `result`. The condition tests `result.type` first and reads `result.message.stop_reason` second.
- Each retry reuses the original `custom_id`, so `ticket-102` keeps its name in the second batch. The call to the new model, `claude-opus-4-8`, lives under `params`.
- The prompt comes from `prompts[entry.custom_id]`, because the result can't supply it.
- `if retries:` means that a run with no refusals creates no second batch. When one is created, `batch.id` identifies it, and we print that value.